When a security team's application to Anthropic has been pending longer than the target review time, it doesn't need to submit again or write to support. Anthropic sends an email once it has a decision or needs more information. In the meantime, the current status is visible after signing in to the Verification Portal, opening Programs, and selecting "Cyber Verification Program," the program (CVP) for advanced security work with Claude.